Calls to the computer toolset (`computer_toolset_20260801`) often come several to a turn from models that take it, such as Claude Opus 5.6. Each call is a `tool_use` block, and the application owes each one its own `tool_result` in the next `user` message. Every result echoes the toolset name, as in this abbreviated block:

```json
{"type": "tool_result", "toolset_name": "computer"}
```

A turn holding `left_click`, `type` and `screenshot` therefore gets three results, all three marked this way.